A developer building a recipe-planning assistant on Claude Managed Agents shows the agent's reply as it is generated, and wonders whether those early words might differ from the finished message.

Live previews come with a guarantee that settles this. A stream opened with the `event_deltas[]` query parameter receives `event_delta` events carrying incremental text:

```json
{"type": "event_delta", "event_id": "sevt_01abc...", "delta": {"type": "content_delta", "index": 0, "content": {"type": "text", "text": "Here is the summary"}}}
```

Concatenating these fragments in arrival order, keyed by `(event_id, index)`, yields a prefix of `content[index].text` in the buffered event, which is the complete `agent.message` emitted after the model request finishes. The words on screen therefore match the opening of the final recipe plan. The prefix may fall short of the whole text, because the server can shed deltas under load, so the app swaps in the buffered message's content once it arrives.